# Worked example: running a Claude Code MCP skill from a phone

Priya uses Claude Code with an MCP server named `docs`, which provides a skill called `docs:pdf`. MCP skills are skills that a server delivers along with its tools. She wants to run this one on `report.pdf` while away from her desk, and she considers three routes.

**Route 1: Remote Control into a terminal session.** A terminal is a supported place for MCP skills, as are terminals in JetBrains IDEs, the VS Code extension, and local sessions started in the Desktop app. Priya leaves an interactive terminal session running, connects to it over Remote Control from her phone, and asks Claude to use the `pdf` skill. A browser works the same way. On Claude Code v2.1.332 or later she can also send the command itself:

```text
/docs:pdf report.pdf
```

**Route 2: `claude remote-control` server mode.** This mode has stricter conditions. MCP skills are unsupported in it on Team and Enterprise plans, on Claude Code versions before v2.1.349, and in any session she did not start at claude.ai/code or in the Desktop or mobile app.

**Route 3: a cloud session.** Cloud sessions support MCP skills when started at claude.ai/code or in the Desktop or mobile app. They don't when started with `claude --cloud` or from Slack, and scheduled tasks, claude.ai project threads, and self-hosted environments are excluded too.

Priya's terminal session already shows `docs:pdf` when she types `/`, and it runs v2.1.332, so she takes the first route and sends the command from her phone.